Kwame's Java help-desk console shows an agent's reply as it forms, using string-joining code he wrote to assemble the fragments. A teammate has asked whether their SDK version, 2.48.0, supports two newer features called dreaming and MCP Tunnels.

It does not, but the next one does. Version 2.49.0 of the Anthropic Java SDK, released on 2026-07-16, added API support for dreaming and for MCP Tunnels. Its helpers also gained a session delta accumulator for `agent.message` previews, which is the piece Kwame can use in place of his own assembly code.

Upgrading to 2.49.0 or later covers all three. For dreaming, a later release added more control: version 2.54.0 (2026-08-13) added `output_behavior` to dream creation, which chooses between creating a new memory store and updating the input store in place.